A finance lecturer named Tomás was planning a term on company valuation and wanted to know exactly which tasks a Claude add-on could cover before mentioning it to students. He opened the Daloopa plugin in the Claude marketplace and read the "What's included" list. It names six skills: build-model, bull-bear, capital-allocation, comp-sheet, comps and dcf. Each is a named unit of financial analysis within the plugin. Tomás matched them to his syllabus. Two produce Excel models, build-model for a multi-tab financial model and comp-sheet for an industry comp sheet. The bull-bear skill frames scenarios, capital-allocation examines buybacks and dividends, comps handles trading comparables, and dcf covers discounted cash flow valuation. With all six names written down, he knew which weeks the Daloopa plugin related to.